A supervising analyst who signs off on drafts turns first to the conclusion. She checks that it states the call on the stock, the expected price, and what could help or hurt.

In the initiating-coverage skill (equity-research plugin, Anthropic's financial-services repository), Phase D of Task 5 (Report Assembly) closes with a level 2 heading, 'Price Target and Recommendation'. Claude is told to extract the 'Price Target' section from Task 3's markdown file and convert it to Word paragraphs. It should include the final recommendation (BUY/HOLD/SELL), the price target with % upside, key catalysts and key risks.

The repository's README states that nothing in it constitutes investment advice, that its agents draft work product for review by a qualified professional, and that every output is staged for human sign-off.